A founder with a few dozen employees keeps turning down projects that seem sized for a much larger company, and wants to know whether any comparable firm has found a way to accept them. One example comes from Blank Metal, an AI-native engineering firm founded in 2025 with a team of 30, which helps enterprises take AI from pilot to production. Blank Metal has an internal platform called Shippy. Elli Rader, the firm's Chief Revenue Officer, described it in a Claude customer Q&A: "Powered by Claude, Shippy lets us take on work that would normally be well beyond a team our size." Rader added a second role for the platform: with Claude updates arriving almost weekly, Shippy is where the team tests almost all of what is new.